**Changes that live outside your request body**

An MCP server's tool list can change, and so can the file behind an image or document URL, while your comparison of `system`, `tools`, and `messages` turns up nothing. A thinking block that was omitted, reordered, or restored is just as worth hunting for. Any of these can make the Claude API report `prefix_binding_mismatch` on a model with preserved thinking, such as `claude-fable-5-2`. Lacking logs, resend and let the 400 error describe the difference, which it may or may not do. With the `thinking-binding-controls-2026-08-01` beta header, the setting for that is:

```json
{
  "thinking": {
    "type": "adaptive",
    "block_binding": {
      "prefix_mismatch_behavior": "error"
    }
  }
}
```